An IT administrator at a publishing house, Tomás, has scripts that authenticate with an Admin API key. He adds a step to see which service accounts belong to the editorial team's workspace and plugs in the same key, but that credential is the wrong kind for this call.

The Claude API's List Service Account Workspace Members endpoint, `GET /v1/organizations/workspaces/{workspace_id}/service_accounts`, does not accept Admin API keys. It requires an OAuth access token that carries the `org:admin` scope. Tomás can get one in either of two ways. The first is to log in with the `ant` command and request that scope:

```bash
ant auth login --scope org:admin
```

The second is a workload identity federation (WIF) rule. Whichever route he takes, he sends the resulting token in the `Authorization: Bearer` header of the request.